The automated release PR pipeline of the anthropics/anthropic-sdk-java repository is the route by which changes to the Anthropic SDK for Java are published. According to the repository's CONTRIBUTING.md, changes made via this pipeline should publish to Maven Central automatically. For changes that are not made through it, the file says "you may want to make releases manually."